**Timeline of a test cycle for the Daily brief deployment**

The Daily brief quickstart (`managed-agents/daily-brief` in anthropics/claude-quickstarts) is a scheduled deployment on Claude Managed Agents. A round of testing passes through these stages.

**Creation.** `agents/setup.sh` pauses the deployment at the moment it creates it. The deployment should remain paused for as long as testing lasts.

**Trigger.** Manual runs are accepted while the deployment is paused, so the tester checks a run with `scripts/run.sh` and has no need to wait for the cron schedule in `deployment.md`. A run in progress can be followed live:

```
ant beta:sessions connect <id>
```

**Execution.** A scheduled run of this agent is always a new session that follows the steps in `agent.md`, and spending is capped at $5 per run. The session reads preferences from `/mnt/memory/preferences/preferences.md`, in a memory store it cannot edit. Its working memory is `/mnt/memory/state/`, where bookmarks, ledger, notes and run records are both read and written.

**Inspection.** The output of `scripts/run.sh` contains the `session.error` events, the last message from the agent and the run records from the state store. A source that was unreadable shows up in the error events, one example being `mcp_authentication_failed_error` with `github` named in it. Should a run record read `status: held`, the post failed to reach its destination, and by design the rest of the state store is as it was before.

**Cleanup.** Once testing is done, `scripts/reset-state.sh` clears the state store. To remove the project altogether, `scripts/teardown.sh` takes down all six resources.